# How to give one Slack channel a single item in Claude Tag

Claude Tag controls what Claude can reach in Slack through three levels called scopes: the **Slack** page (every connected workspace and channel), a workspace's page, and a channel's page. Access often arrives through a bundle, which carries several items together, but one item can be added without a bundle.

1. Go to `claude.ai/admin-settings/claude-tag` and open the **Channels** tab under **Claude's access**.
2. Open the **Slack** page, or the page of the workspace or channel that needs the item.
3. Under **Claude's access**, select **Add**.
4. Choose **Connector**, **Repository**, **Plugin**, or **Skill**.

The dialog opens on the tab for the kind you chose. You can switch kinds with its **Connectors**, **Plugins**, **Skills**, and **Repositories** tabs.

**Connectors.** The top of this tab shows connectors already on the **Claude's connectors** tab of **Claude's access**. Below them, **Connect new** offers services you can connect for this place. The page you started from sets the reach: a credential connected from a workspace's or channel's page is added to that place only, while one connected from the **Slack** page applies everywhere.

**Plugins and Skills.** These tabs show what is already on the **Skills and plugins** tab of **Claude's access**. An Owner working from a workspace's or channel's page can also search the rest of the organization's library from the dialog.

**A host that needs no credential.** Choose **Domain** from the same **Add** menu to let Claude reach a host from that place without a credential.